Incremental content on a Claude Managed Agents (beta) stream has to be matched to the event that it previews, and `event_id` does that job (Java `eventId`, PHP `eventID`, C# and Go `EventID`). The field comes in `event_delta`. The `type` and `id` of the upcoming event are given by `event_start`, sent when generation of the previewed event begins. Streams get both types after opting in with the `event_deltas` parameter, and neither is ever saved to the session's event history.